Priya runs marketing for a small tea company, and she wants to know what people are saying about it online without leaving the chat window where she already drafts her copy. She would like to look into those conversations by asking plain questions.

The Claude marketplace lists an app for this purpose called Brand24, under the tagline "Analyze online discussions". It gives access to social listening insights, meaning findings drawn from online conversations about a brand, through conversations in Claude. The insights come from the user's own Brand24 data, so the answers Priya receives rest on what her Brand24 projects hold. To set it up, she opens the Brand24 listing in the Claude marketplace and selects "Add to Claude", which opens in a new tab. She can then ask Claude about her brand.